**How does Claude Code's sec-default mod treat `session.identity`, and what changes on a machine where it isn't seated?**

With sec-default seated, a `user`-tier caller (a plugin a person installed) is refused: the call resolves with `deny`. Every other caller continues past the user tier, so a person's plugin neither calls, sees nor answers the event.

Where sec-default is not seated, by design a person's hook sits above `privacy` and can see or answer a call that no organization's mod made; with `privacy` off too, a person's plugin is answered. What it sees includes `accountId` and `accountCreatedAt` and, under a pin, the organization's fields and the pinned `email`.